The review-reputation skill in Anthropic's Small Business plugin tells Claude never to total a rating average across review platforms when counting. Its reasoning is that Google's average and Yelp's average are different numbers about different populations of reviewers. The skill warns that an owner who repeats a blended figure to a customer will be wrong.